**Q: We route Claude Code through Amazon Bedrock. Does our Claude Enterprise HIPAA configuration follow those sessions? Would Google Cloud or Microsoft Foundry be any different?**

It doesn't follow them, and the answer is the same for all three. Claude Code through Amazon Bedrock, Google Cloud's Agent Platform, or Microsoft Foundry remains available in an organization with the HIPAA configuration applied, but those sessions run without the configuration and aren't covered under Anthropic's Business Associate Agreement (BAA).

The HIPAA configuration brings Claude Code (local mode), meaning the terminal and the Code tab of Claude Desktop, under the BAA. That coverage holds only when Claude Code connects directly to Anthropic, not through a cloud provider or gateway. Keep protected health information (PHI) out of these sessions.